`autoModeRules` must be well formed for Auto mode to stay available in Claude Desktop on 3P (third-party mode). The key, supported since version 6.28899.2, is an object with five child attributes: `allow`, `soft_deny`, `hard_deny`, `environment` and `classifyAllShell`. A malformed value, such as one that includes an unknown member, turns Auto mode off on the user's device. It stays off until an administrator corrects the value.